A structured outputs schema, sent to the Claude API in `output_config.format`, reduces latency in a specific situation: when a free-text answer from Claude would arrive with a preamble or would need parsing. It does not help an agent whose answer is already constrained. The desk agent in the Claude Cookbook's latency optimization guide (November 2, 2026) answered through a custom tool that constrained model output in the same way, so adding a schema would have saved it nothing.